**How does Binder Gauntlet look at the two ends of a designed binder? I assume it does more than read the sequence.**

It does use the structure. The developability-checks reference of the Binder Gauntlet skill, in the GitHub repository anthropics/life-sciences, has Claude compute two things for the first 3 and the last 3 residues of the binder. One is their relative SASA (solvent-accessible surface area), which shows how exposed each end is. The other is their minimum distance to any target atom in the complex model, which shows how close each end sits to the bound target. Those two numbers then inform which terminus Claude recommends for tags or fusions.